`org:admin`, when it is the only scope on an OAuth token, grants administrative access and no access to the Messages API. Such a token manages an Anthropic organization through the Admin API at `https://api.anthropic.com/v1/organizations/*`, where it covers nearly all endpoints of a Console organization. Admin API keys (`sk-ant-admin...`) have the same limit: they, too, don't work on the Messages API.